Checking in Terraform whether a Claude Managed Agents agent can consult an advisor model, spawn session threads or start workflow runs does not mean reading a true or false value. The Anthropic Terraform provider expresses each of these capabilities as a pair of nested attribute blocks named `disabled` and `enabled`, and every `disabled` block contains no attributes. This pattern applies to `advisor`, `subagents` and `workflows` within `multiagent.multiagent_20261001` of the `anthropic_beta_agent` data source.